**Who to contact to run Claude Managed Agents on your own server**

A team that wants to host Claude Managed Agents itself needs to be granted access, and the people to ask are its Anthropic account team. The offering to name in that request is self-hosted Claude Managed Agents. Check first whether one of your Claude Console organizations already has it; if so, sign in and switch to that organization.